**Which app version is needed to schedule Claude on your own machine**

Before setting up Claude to run recurring work locally, such as a daily code review in a folder on your computer, check which release of the desktop app is installed. Local scheduled tasks, created from the **Code** tab of Claude Code Desktop, are supported only from a certain build onward. The required version is Claude Desktop 1.1.5368 or later.